During an overnight `/claude-api hillclimb` session on a math-homework helper, a proposal from the analyzer subagent led to an edit of the grading script, which is listed in `_state.json.harness_paths`. The next eval run refused to proceed. The developer wonders whether unattended rounds should simply approve such edits automatically.

They must not. The stop is the intended work of the eval scaffold's harness-integrity gate, which compares a hash of the harness files with the last approved one. A round that edits a listed harness file, whether by accident or through an analyzer proposal, stops the next run until the user has seen the diff and approved it. The `--approve-harness` flag records that approval. It is the user's to run and must never be passed from an unattended round. He should read the grader diff, then approve it himself or undo the edit.